**When other instrumentation overlaps with Anthropic SDK tracing**

Work out which job your other tooling already does before changing the Anthropic SDK's OpenTelemetry settings. If HTTP client instrumentation adds trace context and baggage headers to outgoing requests, you can keep the SDK's spans and stop only its headers by disabling `propagation`, an option that the C# SDK lacks. If a separate library traces the SDK itself, you can stop the SDK's own spans on that one client. Python does that with `quiet_client = Anthropic(open_telemetry=False)`.